**Percentile versus mean when comparing speed**

The report produced by an eval hill-climb on a Claude API app shows latency as a mean. Latency work judges configurations at a chosen percentile, which is a different statistic, so reading the report's column answers the wrong question. To rank two configurations properly, calculate that percentile directly from the per-task rows of each run, which are stored in `results.jsonl`.